Wanting to be upfront, a junior estimator thinks of adding a note to a customer's estimate that explains it is a rough figure built from assumed machine hours. The quote-build skill of the Claude for Manufacturing plugin keeps such notes out.

For a path A line, one priced from text specifications with no drawing, the customer document says nothing about how the price was estimated. It does not use "ROM" or "rough order of magnitude", and it does not mention text specs, path, model, hours or basis. The outbound check rejects these terms in the `=== CUSTOMER QUOTE — SENDABLE ===` block like any other basis label.

The customer still learns the price's status, in customer terms: the title is Budgetary estimate, and the assumptions say that it is for planning only and not an offer. The ROM notice and hour labels belong on the internal sheet.